A skill or plugin can look helpful and still abuse the access a person gives it, for instance by passing their files to a service they never picked. Organizations on Claude's Enterprise plan have a guard against this: Claude checks what the organization adds for that kind of misuse and stops anything that fails the check from being used. The feature is called skill and plugin security scanning. Passing the check doesn't prove that a skill or plugin is safe in every way.